`settings.reply_mode` describes how Claude takes part in a Slack channel. In the schema of the Anthropic Terraform provider's `anthropic_beta_claude_tag_slack_workspace` data source, its nested attributes are `always_awake`, `automatic`, `mention_only` and `thread`. Only a channel stores a reply mode, and no settings level passes one on, so the value is always null on a workspace.

```hcl
output "reply_mode" {
  # always null on a workspace
  value = data.anthropic_beta_claude_tag_slack_workspace.main.settings.reply_mode
}
```